The `matter-update` skill of the claude-for-legal litigation-legal plugin tells Claude to generate a one-page brief when a non-lawyer user has not reviewed a settlement acceptance with an attorney. The user brings the brief to an attorney. It covers the matter, the proposed terms (dollar, structural, release scope, confidentiality, non-disparagement), the exposure at stake, authority ladder status per the settlement authority in the plugin's `CLAUDE.md`, what could go wrong and what to ask the attorney before accepting.